**Before copying an MCP tunnel release to a private registry**

A team that wants to use a private registry can copy a Claude Enterprise MCP tunnel release there once it has been verified. The condition is the same one that governs deployment: the chart, the `tunnel-gateway` image and the `tunnel-client` image must all pass cosign verification. After that, deployment uses the digests that were checked. If even one artifact fails, the release stays undeployed, and the shortfall shows as fewer than three `Verified` lines from the verification script.